The `tests/` directory of Anthropic's openshell-policy quickstart uses a stand-in prover in place of NVIDIA OpenShell's policy solver. Its tests run `../openshell/on-work.sh` for real, against a stub `openshell`. One file uses the genuine tool: `test_real_prover.py` runs the shipped base policy and the demo ceiling (the signed limit on an agent's network access) through the real `openshell-prover` when that program is on `PATH`, as it is in CI.